Payroll, collections and recurring reporting are the three directions an owner may be pointed in once the books are closed. A payroll risk flagged by the forecast leads to `/plan-payroll`, phrased as "can I make payroll." Freshly confirmed accounts receivable feed `invoice-chase`, under "Who owes me money?" Getting the numbers to recur is handled by `/report-pack`, under "The weekly pack, on schedule." All three offers are listed in close-month, the month-end skill of Anthropic's Small Business plugin.